**Our auth token rotates hourly and it lives in a tool's description. Names and schemas stay the same. Is that a problem for thinking blocks?**

Yes. On Claude API models with preserved thinking, such as Claude Mythos 5.2 or Opus 5.5+, every `thinking` block is tied to the `tools` that were sent when it was produced. Swapping in a refreshed token changes the entry's text, which counts as a re-render, and the reasoning is dropped (`drop_block`) or the request fails (`error`). Dates, live listings and version strings in a description cause the same break. Treat each `tools` entry as read-only for the conversation's lifetime: both the description and the schema text stay exactly as first sent.